**aspell, hunspell, and ispell for Claude Code spell checking**

aspell, hunspell, and ispell are the three spell-checker programs Claude Code can use to underline misspelled words in the prompt input. One must be installed and on your `PATH`. Claude Code looks for them in the order aspell, hunspell, ispell and runs the first it finds, on every platform; on Windows, a `.cmd` shim installed by a package manager counts. Run the matching command in your terminal to confirm the program is reachable:

```bash
aspell --version
hunspell --version
ispell -v
```